A computer science student, Wen, set up Claude Code months earlier with the same package manager she uses for her JavaScript coursework. After an update, a notice told her that her installation method was deprecated, and she wanted to know what to do.

That notice arrived with Claude Code 2.1.15, which added a deprecation notification for npm installations. It told users to run this command:

```bash
claude install
```

Alternatively, it directed them to https://code.claude.com/docs/en/setup for more options. The Claude Code README also marks installation via npm as deprecated and recommends other methods, such as `curl -fsSL https://claude.ai/install.sh | bash` on macOS and Linux. The 2.1.15 release carried one other listed change: it improved UI rendering performance with React Compiler.